Highly repetitive files, or near-duplicate paths, can make the content scan reject a plugin version's archive before checking what the files say. Near-duplicates are paths separated only by letter case, Unicode normalization, or trailing dots and spaces; a Git-synchronized plugin with `read.md` next to `Read.md` is an example, and one file needs a new name. Rescanning does not help, so edit the files and store a new version. The Claude Plugins API reports the condition as `scan_invalid_archive`, hyphenated under the `ce-plugins-2026-09-01` beta.